A grocery delivery company's scheduled job labels Claude projects by warehouse. One night every call came back "not found", and the job worked through its entire queue anyway, filling the log with the same failure. The developer wants it to notice early and quit.

For code that calls the project tag endpoints of the Claude Admin API (beta, header `ce-project-tags-2026-10-09`), the rule is to list the tag keys at the start of each run. Tag keys are the label names that the organization has defined. The call is List Project Tag Keys:

```
GET https://api.anthropic.com/v1/organizations/apps/project_tag_keys
```

If this first request returns a `404` error, the code should stop the run. The developer puts the call ahead of the project loop and exits on `404` with one clear message. These endpoints count toward the Admin API rate limit, so stopping also saves requests.